**Blast Radius: what it needs on the machine**

Blast Radius, a Claude Code mod that pauses risky shell commands and previews their effect, has no packages to install. It uses no environment variables and has no configuration. It calls tools that are already on the machine, so `bash`, `git`, `find` and `du` must be on the `PATH`. For database migrations it also relies on the project's own tool, for example `python3 manage.py showmigrations`.